Product requirements for a theater group's internal reporting portal list a free date picker and a menu for slicing Claude spending several ways at once. So far the developer has run only one query, a single month of cost grouped by `tags.claude_apps[cost_code]` in the Usage and Cost Analytics API, which covers tagged projects, chats and sessions.

Grouping by `tags.claude_apps` has limits, and they should be checked before changing the range or adding another dimension such as `claude_project_id`. The developer should look them up before deciding which date spans and combinations the portal offers.

The considerations for a report by project tag, the report that counts only project tags, apply to reports with chat and session tags as well. The portal's design has to account for those too. Reports with chat and session tags are in beta for eligible Claude Enterprise organizations.